**Q: Beyond titles and headings, what else is on the on-page checklist in the Marketing plugin's `/seo-audit`? I'm curious about links and images in particular.**

Both are covered, along with URLs. For internal linking, the `/seo-audit` skill in the Marketing plugin of anthropics/knowledge-work-plugins checks that pages link to related content, that orphan pages are identified and that anchor text is descriptive. For images, it checks that all of them have descriptive alt attributes (alt text), with keywords included where relevant.

URL structure is also evaluated: addresses should be clean and readable, include keywords, and avoid excessive parameters or depth. These checks apply to key pages such as the homepage, top landing pages and recent blog posts.